An employee or student who wants Claude to work with their organization's Microsoft account cannot start alone. Whatever Claude plan they have, their Microsoft organization first needs approval from a Microsoft Entra Global Administrator. When the plan is Team or Enterprise, there is a further requirement on the Claude side, where someone with the Owner or Primary Owner role has to add the integration. These steps are the organization's setup of the Microsoft 365 connector for work or school accounts.